`suppress_notification` is an optional boolean in the body of the Claude API's beta Approve Spend Limit Increase Request endpoint. It controls the email that follows an approval. Anthropic emails the requester, the member who submitted the spend limit increase request, unless this parameter is set. The following body approves a $500.00 limit in a USD organization without that email:

```json
{
  "amount": "50000",
  "suppress_notification": true
}
```